**Finish what's open, start nothing new**

Once spending reaches the cap, a Claude Managed Agents (beta) session draws a line between closing out existing work and beginning more. A client can still confirm a tool call, return a tool's output, or interrupt. It cannot give the agent a fresh instruction: `user.message` and similar events come back with a 400 error listing what is permitted. The permitted types are `user.interrupt`, `user.custom_tool_result`, `user.tool_result` and `user.tool_confirmation`.